**Q: Set `userPluginUploadsEnabled` to false. Users still see "Upload plugin" and "Create a plugin". Did it fail?**

Probably not. In Claude Desktop on third-party (3P), version 19.39161.0 or later, those two menu items are also how users add skills, so they stay visible when only plugin uploads are off. The key still does its job: with `userPluginUploadsEnabled` set to `false`, users can't upload plugins or create them with Claude. Your organization's plugins stay in place, and so do plugins that users uploaded earlier. To hide both **Upload plugin** and **Create a plugin**, also set `skillCreationEnabled` to `false` in the managed configuration, which stops users from creating or uploading skills.